**Support scenario: "Is your app still connected to my Claude account?"**

A user writes in with that question. Answering it is one of the four situations in which sign-in connections matter for an app that uses Sign in with Claude (a Beta Service whose behavior can change). The other three are storing refresh tokens for users, cutting off one user's access, for instance after a token leak, and seeing an error from a refresh that used to work. A sign-in connection is the record of a lasting link between the app and the user's Claude account.

The teammate who answers needs the Admin role. They open the app from the OAuth apps page of the Claude Console, at platform.claude.com/customers/oauth-apps, and use two tabs together, because neither answers the question alone.

**User events** ties a person to an ID. It lists each sign-in from the last 28 days and shows a **Connection ID** for those that have one. When the sign-in included the `openid` scope, the **Identity** field holds the `sub` from the user's ID token claims, which the teammate matches against the user's `sub`.

**Overview** shows what is active. Its **Linked customers** section lists active connections of every type. Sign-in connections carry the type `individual`, and their rows don't name the user, which is why the ID has to come from the other tab.

If the user's most recent Connection ID appears on Overview, the link is active. For sign-ins that request only sign-in scopes, there is no second one to look for: the connection belongs to the user, not to an organization, and each user has at most one with a given app.

When no ID turns up, the user can look on claude.ai in **Settings > Account**, under **External apps you signed in to with Claude**, where users unlink apps.